**Questions about approval prompts in the Managed Agents reference loop for TypeScript**

In Claude Managed Agents (under `client.beta` in the TypeScript SDK), a tool call whose `evaluated_permission` is `ask` waits for a `user.tool_confirmation` event with the result `allow` or `deny`. The reference custom tool loop sends that event from this function, where `approvedByUser` is yours to write and `send` is the loop's retrying helper:

```typescript
async function confirm(call: ToolCall, signal: AbortSignal) {
  const approved = await approvedByUser(call.name, call.input, signal);
  await send(
    {
      type: "user.tool_confirmation",
      tool_use_id: call.id,
      result: approved ? "allow" : "deny"
    },
    signal
  );
}
```

*A colleague approved the call from another client while my prompt was on screen. Whose answer counts?*
The confirmation processed first decides, whether it came from your process, an earlier run of it or a separate client. A processed allow also ends a prompt that is still open for that call.

*What is the `signal` argument for?*
It is an `AbortSignal`. Your `approvedByUser` should stop when it aborts, and so should `callTool`, the function you write to run the tool.

*Could something other than a person send the allow?*
Yes. A script can approve its own call if it can use an API key, a Claude API access token or the cloud credentials of a self-hosted worker. The primary defense is to deny the script access to all three.

*My setup cannot keep them away from the script. What then?*
Stop treating the session's confirmation as sufficient. Record your user's answer before sending it, and run an `ask` call only when that record allows it. An allow that the script sent for itself then has no matching record, and the tool does not run.